**Are "Agent Skills" and the "Skills API" two names for one thing on Claude Platform? I keep mixing them up.**

They are related, but the names refer to different things. Agent Skills are the skills themselves. Three things characterize them: a folder structure, the `SKILL.md` format, and a defined loading behavior. The Skills API is the API for skills, and its path is `/v1/skills`. A quick way to sort your questions is by subject. How to lay out the folder, how to write `SKILL.md` and how a skill gets loaded are Agent Skills questions. How to call `/v1/skills`, or how to migrate from `skills-2025-10-02`, is a Skills API question.